**Q: Our inventory MCP server is only reachable on our private network. Does Claude Platform have something that can reach it there?**

MCP tunnels are meant for this. A tunnel routes traffic to MCP servers that run inside your private network. On Claude Platform the feature is in research preview, so you first request access at claude.com/form/mcp-tunnels. Claude Enterprise has separate guidance for MCP tunnels.

A tunnel only routes; it does not host MCP servers. Having one or more servers already running in your private network is a prerequisite, and your inventory server satisfies that as long as it is up. From there you create the tunnel in the Claude Console and run the tunnel stack inside your network, using either the Helm or the Docker Compose deployment.